The written record of a measured latency search (many latency changes to a Claude API workload, weighed on an eval) follows a strict sequence. The plan and the decision rules enter the report file ahead of the first comparison. After that, each stage's results are written down before the next stage's results are read. The purpose is that no rule gets chosen after its result has been seen. A rule can be changed later, and it then carries its reason beside it.